**I'm writing a small wrapper around the Claude API's organization endpoints. What kind of thing do I actually get back when I fetch a federation rule?**

Get Federation Rule (`GET /v1/organizations/federation_rules/{federation_rule_id}`) returns a `BetaFederationRule` object. That object represents an authorization rule binding an external OIDC identity to Anthropic. In the example 200 response, its `type` field is `"federation_rule"`. Here are three of the fields from that response:

```json
{
  "id": "fdrl_01SDCCSbTxrXDpWc1phhtcfK",
  "name": "prod-deploy-pipeline",
  "type": "federation_rule"
}
```

Take care not to mix up this top-level `type` with the one nested inside the rule's `target` object, which is `"service_account"` in the same example. Calling the endpoint takes an OAuth access token with the `org:admin` scope; Admin API keys are not accepted.